The `add_results` helper in Anthropic's Python async tool loop for the Claude Messages API expects the last message to hold only tool results, and it rebuilds that message:

```python
def add_results(results: list[ToolResultBlockParam]) -> None:
    if last_results:
        messages.pop()
    for result in results:
        last_results[result["tool_use_id"]] = result
    messages.append({"role": "user", "content": list(last_results.values())})
```

That design fits a program with one user message at the start. To accept more messages, store the user's text apart from the results, let the helper build every `user` message, and place the text after the tool results.